Quantium's Justin Spratt, speaking with Anthropic in a Claude Enterprise Q&A, said enterprise data "has to hit a model to produce value." He added that interoperability between the hyperscalers, the large cloud providers, is real. Among the customers of Quantium, an Australian AI and data analytics company, he said the more sophisticated digital-native ones treat the agent layer, where AI agents are built, as a separable choice.